Diego maintains his company's React component library. The product team wants Claude's mockups to use the real buttons and spacing, so he has started taking screenshots of components and describing each one in a chat. It's slow work.

Since the library is already React code, he can have Claude Code create a design system from it. A design system is the set of colors, typography, components, and layout patterns that Claude applies to new designs and decks. In Claude Code, Diego runs:

```
/design-sync
```

The command reads his tokens and components directly. It works best for product design systems that live in code, whereas asking Claude in a chat works best for brand systems built on fonts, colors, and guidelines.

Design systems are in beta on Pro, Max, Team, and Enterprise plans, and on Enterprise they stay off until an owner turns them on.